**Pre-warmed checkout**

A pre-warmed checkout is a clone that the operator supplies to a runner in a Claude Code self-hosted environment, so that sessions skip the cold clone. Runners run cloud sessions inside your network, and the feature is in public beta on Team and Enterprise plans. When no `checkout` lifecycle hook is configured, the runner keeps one canonical clone per repository and reuses it across sessions. Place your clone at that same path:

```
<base-dir>/<repo-owner>/<repo>
```

The technique matters for large repositories, where cloning can account for most of a session's startup time.